**Q: My Claude API calls worked with `temperature` set, and after switching to Claude Opus 5.6 they return a 400. Is there a new allowed range?**

The parameter itself has to go. On the Claude API, the sampling parameters `temperature`, `top_p` and `top_k` produce a 400 `invalid_request_error` on Claude Opus 5.6, Claude Sonnet 5.6, Claude Opus 5.5, Claude Opus 5, Claude Fable 5, 5.1 and 5.2, Claude Opus 4.8 and Claude Opus 4.7. Delete whichever of the three your request carries and send it again. A 400 isn't retryable, so resending the same body will keep failing. If shared code adds these fields to every request, make it skip them for the models listed.